**Narrowing chat project usage to certain projects, groups or users**

Suppose a Claude Enterprise administrator wants activity for either of two projects, but only from one user. Two `project_id` conditions combine with OR, and the `user_id` condition joins them with AND. Besides those two dimensions, `rbac_group_id` is the only one accepted; others produce a 400 error. Up to 100 such `dimension:value` conditions fit in the `filter[]` query parameter of the Claude API's beta Get Chat Project Usage endpoint, called with a `read:analytics` key.

```
GET /v1/organizations/analytics/apps/chat/projects?filter[]=project_id:{id1}&filter[]=project_id:{id2}&filter[]=user_id:{id}
```